Dmitri is auditing what his team's coding assistant sends to the Claude API. Each request opens with a system prompt of about 6K tokens, followed in his notes by detailed definitions for several tools and some message text that recurs on every call. He wants to know which of these are worth optimizing.

All three are the kinds of content where prompt caching pays off most. Prompt caching lets the Claude API store content on a first request and read it back on later ones, and it is particularly valuable for large system prompts, complex tool schemas and repeated message content. A 6K token coding assistant prompt is a typical example of the first kind, and a multi-tool definition set is typical of the second.

Before enabling it, Dmitri checks that each piece is sent identically every time, because caching helps only with unchanged content.